# Post-Incident Review: The Refused Starts That No Alert Caught

This hypothetical review concerns a document-processing service built on dynamic workflows in Claude Managed Agents (beta), where an agent starts workflow runs that divide a large job among threads.

**What happened.** During a busy period the agent tried to start a run while 10 were already open, which is the default limit. The server refused the start. The team's capacity alert stayed silent, and the Python event consumer logged a `KeyError`.

**Why the alert missed it.** The rule looked for `max_workflow_runs_error` inside `result.error` on `workflow_run.status_ended`. That error type never appears there. A refused start creates no run, so no ended event follows, and `max_workflow_runs_error` is sent only as `error.type` on `workflow_run.error`.

**Why the consumer raised.** It indexed its table of runs with the event's `workflow_run_id`, which was `null`. The `workflow_run.error` event serves two purposes: it reports an error in a run that exists, and it reports a start that was refused. A `null` id marks the case where no run was created.

**The fix.** The handler, which receives each event as a parsed dictionary, now branches on the id first:

```python
def on_workflow_run_error(event, runs, alert):
    err = event["error"]
    run_id = event["workflow_run_id"]
    if run_id is None:  # no run was created
        if err["type"] == "max_workflow_runs_error":
            alert("open-run limit reached: " + err["message"])
        else:
            alert("start refused: " + err["message"])
        return
    runs.setdefault(run_id, {})["last_error"] = err
```

Workflow run events have no webhooks, so the alert is driven from the primary thread's stream or from listing the session's events.